Visitors to an old town use a walking-tour app in which Claude Opus 5.6 (`claude-opus-5-6`) checks landmarks through tools and then narrates the route. On one long tour the narration ended mid-paragraph, and the developer searched the logs for a failure that was never recorded.

The app uses the streaming tool runner in the Claude API's Python SDK, created by `client.beta.messages.tool_runner(...)` with `stream=True`, a beta-namespace helper that runs tools between turns. In that runner, a truncated text answer is simply the final message. `stream.get_final_message()` returns it like any other closing turn, and the `ValueError` handler is for a different problem, unparseable tool input.

Code that mirrors the history appends this message as the assistant turn and then reads its `stop_reason`. On anything other than `tool_use` or `pause_turn`, the app stops there without calling `runner.generate_tool_call_response()`, which executes tools.